By type, `` `tool_result` blocks must come before other content `` is an `invalid_request_error` with status code 400. The Claude Messages API returns it before it calls Claude. It arises with async tools when text, an image or other content precedes a late result, which is a `tool_result` sent after a call's earlier running result. Batch processing is an exception because it doesn't support async tools: a batched request with the wait tool or a `tool_result` block's `status` field ends with an `errored` result instead of a 400, and should be sent outside a batch.